A studio building a mobile puzzle game wants an agent to generate levels and test them with scripts on the studio's own build machines. The team reaches Claude through Claude Platform on AWS and wonders whether it must move to Anthropic's direct API to get ready-made programs that pick up the agent's work.

Moving isn't necessary. Prebuilt self-hosted workers, which claim Claude Managed Agents sessions from a queue and run the tool calls on your own hosts, are supported through the Managed Agents API on both the Claude API and Claude Platform on AWS. The status is beta on both platforms, for all models. The studio can stay on Claude Platform on AWS, use the `managed-agents-2026-04-01` beta header, and choose between an always-on worker (`ant` CLI or SDK) and a webhook-triggered one (Python, TypeScript or Go SDK only).